Amazon Bedrock's InvokeModel API and Converse API limit mid-conversation system messages (system messages inserted partway through a conversation with Claude) in different ways. InvokeModel takes them, but on fewer Claude models than other platforms do: ARN-versioned models are excluded, and so are older Claude Mythos models. Converse takes none, whichever model the request names. The feature is still classed as GA on Bedrock overall, so the API being called determines whether it is usable.